A site reliability engineer who maintains his company's LLM gateway, the proxy between Claude Code and the model provider, receives tickets quoting `400` errors like `Input tag 'adaptive' found`. Others name `thinking`. The upstream model build behind the gateway doesn't accept adaptive reasoning, which Claude Code requests for Claude Opus 4.6, Claude Sonnet 4.6, Claude Haiku 5.5, Claude Fable 5, and later models.

The fix is to upgrade the gateway's upstream. Developers using Opus 4.6 or Sonnet 4.6 have an alternative that works instead:

```bash
export CLAUDE_CODE_DISABLE_ADAPTIVE_THINKING=1
```

That workaround is for those two models, so people on Claude Haiku 5.5 or Claude Fable 5 depend on his upgrade.